A developer experience lead has been posting notices in chat that nobody reads, and emailing a page of coding conventions for people to paste into their setups. He also typed the name of an unwanted plugin catalog into a block list, with no result.

The JSON on the Enterprise Admin Console's **Claude Code** page covers each case. Claude Code applies `companyAnnouncements` as a list of text. It applies `blockedMarketplaces` as a list of marketplace sources, and an entry that gives only a name blocks nothing, which explains his failed block.

Three more settings require Claude Code 2.1.359 or later. `strictKnownMarketplaces` takes a list of marketplace sources, `autoMemoryEnabled` applies when the value is `false`, and `claudeMd` takes text. He should confirm that developers run at least that version before relying on those three.